Meal plans from a marathon-training app are about a page long, so its PHP developer sized the output limit to roughly one page. Since the app began using Claude Opus 5.6, plans for complicated training weeks arrive without the last few days.

These requests use adaptive thinking, which lets Claude determine how much to reason before answering. The limit, `maxTokens` in PHP and Java (`max_tokens` in Python, `MaxTokens` in C# and Go), caps total output on the Claude API. Thinking and response text both count against it, so a cap sized for the visible plan alone leaves too little room.

The developer confirms the cause by checking for `stop_reason: "max_tokens"` on the truncated responses. There are two remedies: raise `maxTokens`, or lower the effort level through `outputConfig.effort` so that less of the allowance goes to thinking.